**Q: Is it true that HD in the Zoom Meeting SDK for Web can drop as soon as a third person switches on a camera?**

Yes. The Meeting SDK web reference in the partner-built Zoom plugin for Claude calls this a key limitation: if a third participant turns video on, quality reverts to standard definition.

The same reference gives resolution tiers by meeting size. A 1:1 call can reach up to 1080p, a small group of 2-4 can reach up to 720p, and larger meetings are adaptive. Those first two figures are upper limits, so read them together with the limitation about a third participant's video.